A head of training at an investment firm is writing onboarding notes for new analysts. She wants to show them, in order, the stages by which Claude goes from a company's numbers to a finished estimate of what a buyout could earn.

The returns-analysis skill in Anthropic's anthropics/financial-services repository sets out five steps:

1. Gather deal inputs, covering entry, financing, operating assumptions and exit.
2. Calculate base case returns, including IRR (internal rate of return) and MOIC (multiple on invested capital), with a returns waterfall.
3. Build two-way sensitivity tables.
4. Run scenario analysis across Bull, Base and Bear cases.
5. Produce the output, which is an Excel workbook and a one-page returns summary suitable for an investment committee deck.

Inputs come first because the later calculations draw on them; exit EBITDA, for example, is calculated from the growth assumptions gathered in step 1.